Working on a desktop automation for a hospital's scheduling software, Ivan sees a tool call that asks where the mouse pointer is right now. He needs to route it correctly in his dispatcher.

The call is `cursor_position`, part of the computer toolset in the Claude beta Messages API. The tool gets the current (x, y) pixel coordinate of the cursor. Its block type, `BetaComputerCursorPositionToolUseBlock`, has `type: "tool_use"`, an `id` string matching `^[a-zA-Z0-9_-]+$`, an `input`, `name: "cursor_position"` and `toolset_name: "computer"`, plus an optional `caller`. The input type, `BetaComputerCursorPositionInput`, lists no fields.

```json
{
  "type": "tool_use",
  "id": "call_3",
  "name": "cursor_position",
  "toolset_name": "computer",
  "input": {}
}
```

Ivan's dispatcher matches on `toolset_name` and `name` to select the handler that reads the pointer's position.